**Q: Do the logs from `CheckQuality()` in the Zoom plugin's `QualityMonitor` class show raw enum numbers? That's what I'd expect from C++.**

They show readable labels instead. The example, part of the Windows Meeting SDK guide in the Zoom plugin for Claude, passes each `ConnectionQuality` value through a private helper named `QualityToString`, which is built on a switch statement:

```cpp
const char* QualityToString(ConnectionQuality q) {
    switch (q) {
        case Conn_Quality_Unknown:   return "Unknown";
        case Conn_Quality_Very_Bad:  return "Very Bad";
        case Conn_Quality_Bad:       return "Bad";
        case Conn_Quality_Not_Good:  return "Not Good";
        case Conn_Quality_Normal:    return "Normal";
        case Conn_Quality_Good:      return "Good";
        case Conn_Quality_Excellent: return "Excellent";
        default: return "Unknown";
    }
}
```

Each of the seven enum values has its own label. Anything that matches no case falls to the default branch and comes back as "Unknown", the same text used for `Conn_Quality_Unknown`.